A nonprofit's grants officer asks for the current status of an application, and a dozen items across chat, email and shared files match. She wants to know why one would be placed ahead of another.

The `search` skill in Anthropic's enterprise-search plugin has Claude rank results on four factors. Relevance is how well a result matches the query intent, meaning what the user is looking for. Freshness favors more recent results for status and decision queries. Authority weighs the kind of source, such as an official doc against a chat message. Completeness ranks results with more context higher.

Her question is a status query, so freshness applies: yesterday's update ranks higher on that factor than a note from months ago. A message that explains the situation also ranks higher on completeness than a one-line mention.